**Claude Fable 5 came out in June 2026, so it knows about events through June, right?**

The release date and the knowledge cutoff are different things. Claude Fable 5 was released on June 9, 2026, but its reliable knowledge cutoff is January 2026, and its training data cutoff is January 2026 as well. The reliable knowledge cutoff is the date through which a model's knowledge is most extensive and reliable, so do not count on Claude Fable 5 for something that happened in, say, April 2026.

June 2026 is the knowledge cutoff of a different model, Claude Fable 5.2, which is the current Fable model. Claude Opus 5.6 and Claude Sonnet 5.6 reach later still, with October 2026 cutoffs.